Music Generator is a plugin listed in the Claude marketplace, where it is described as a chord arranger. It takes explicit MIDI notes, meaning note data written out in the MIDI format, and turns them into an instrumental audio file played on the chosen instrument. The finished file is saved in the user's MegaScenes library. The plugin arranges the notes that the user supplies, and it does so without a text-to-music model.